**Are route names private to our network? A teammate says Anthropic only learns the tunnel ID.**

Your teammate's list is incomplete. In Claude Enterprise, the MCP tunnel client sends Anthropic the following data when it connects:

- The tunnel ID
- The names that you gave your routes, such as `docs`
- The version of the tunnel client and the version of the proxy
- The chart version, if you deploy with Helm

A route is the path along which your proxy forwards a decrypted request to an MCP server's internal host and port. Its name does leave your network, so choose route names knowing that Anthropic receives them. The chart version applies only to Helm deployments.